An on-call engineer who sees a failed run on a cron-scheduled deployment in Claude Managed Agents (beta) first needs to know whether the schedule is still firing. It is still firing if the trigger was rate-limited (`session_rate_limited_error`, next attempt at the next occurrence) or if async tools were unavailable to the run (`session_creation_rejected_error`). It has stopped, with the deployment paused, if a subagent was archived (`agent_archived_error`), the environment was archived (`environment_archived_error`), or a vault was archived or missing (`vault_archived_error`, `vault_not_found_error`). Other unrecoverable session-creation errors pause the deployment too.